To spend fewer tokens on Claude Fable 5.2, pick a lower effort level; effort is the parameter that controls how deeply the model thinks. Switching thinking off is not possible, since this model always runs with adaptive thinking. Code brought over from Claude Opus 5 may still carry a setting that was valid there at effort `high` or below, namely `thinking: {type: "disabled"}`. Delete it, because `claude-fable-5-2` answers it with a 400 error at every effort level.